**Q: Which Claude Desktop keys govern restarting to apply an update that's already installed?**

Two managed keys, both added in Claude Desktop v3.6556.1 (2026-10-22). `installedUpdateEnforcementEnabled` is a boolean described as "Restart to apply installed updates". `installedUpdateEnforcementHours` is an integer that sets the installed-update enforcement window. Those are the MDM names, for plist or registry deployment.

In a local configuration file or bootstrap remote configuration, the two settings share one object under `autoUpdate` and have shorter names, `enabled` and `enforcementHours`:

```json
{
  "autoUpdate": {
    "installedUpdateEnforcement": {
      "enabled": "<boolean>",
      "enforcementHours": "<integer>"
    }
  }
}
```

Replace each placeholder with a value of the type that it names.